**Requirements for the app's default workspace**

The default workspace of a Linked billing app (Claude Platform, beta) is where requests using customers' own access tokens run. The workspace you select must meet two requirements: it isn't archived, and the app's operator service account is a member of it. Your organization's built-in workspace called **Default** can always be selected, since all service accounts are members of it.